The Verification Portal may create or link another organization for customer use while a company sets up to offer Enterprise Frontier Safeguards (EFS) on Claude Platform. When it does, the company completes the remaining setup steps in that organization. In a different case, the company's organization processes protected health information (PHI) and the portal offers no alternative; the company then stops and asks its account team.